Claude's reply text in a Messages API response sits inside a block such as `{"type": "text", "text": "Hello!"}`, and blocks are collected in the `content` array. Token counts appear as `input_tokens` and `output_tokens` under `usage`. The reason generation ended is a value such as `"end_turn"` in `stop_reason`, next to `stop_sequence`, which can be `null`. An identifier such as `msg_01XFDUDYJgAACzvnptvVoYEL` is the `id`. The remaining fields are `model`, `type` with the value `"message"`, and `role` with the value `"assistant"`.